`wordpress-missing-leads-troubleshooter` is part of WordPress Lead Generation & CRO - Automations.app, a plugin listed in the Claude marketplace. It diagnoses a WordPress contact form that says it submitted while the leads or notifications are missing. Working from redacted evidence, the skill separates three kinds of failure: acceptance, notification email and CRM routing.